Dmitri has one evaluation laptop working with Claude Desktop on 3P and Google Cloud's Agent Platform (formerly Vertex AI). The retail chain he works for has three hundred more machines, a mix of Macs and Windows PCs, and his fallback plan is to retype the settings on each one.

The in-app configuration window, opened from **Developer > Configure Third-Party Inference…**, makes that unnecessary. Once the inference provider, the **Vertex AI credentials** card and at least one **Model list** entry are filled in, he clicks **Export**. The export is a `.mobileconfig` file for macOS or a `.reg` file for Windows.

Dmitri then deploys the file with MDM, the device management system that pushes configuration to company devices. The Macs take the `.mobileconfig` file and the Windows PCs take the `.reg` file.